"How many versions do I have to compare?" wonders the author of a video-rendering helper. She wants Claude to keep notes, run commands on her render machine and work with calls that finish later, and she has set aside an afternoon for choosing versions and opt-in headers.

The choice is quick, because Claude Platform lists a single `type` string for each of the three matching tools:

- Memory tool: `memory_20250818`
- Bash tool: `bash_20250124`
- Wait tool: `wait_20261101`

None of them needs a beta header. All three are client tools, so Anthropic defines the schema and her application handles execution. They go in the `tools` array of the request.

The wait tool is part of the async tools feature, whose page lists the models it works with. She should check that list, since supported models vary by tool.